Every few weeks Dana opened a browser tab to see whether the model ID she had pinned months earlier was about to go away. She maintains a small mobile app alone and feared finding out only when something changed under her.

Claude Code raises this for her. It shows a warning in two cases: when the installed Claude Code version lists a retirement date for the requested model ID on her provider, and when that version remaps the requested model to a newer one. In an interactive session the warning appears as a startup notice, so Dana sees it when she launches `claude` in her terminal.

The warning depends on what her installed version lists for her provider. For the current schedule, the published retirement dates are the place to check.